The setup file for an Amazon S3 Case bucket, the bucket where Enterprise Frontier Safeguards (beta) delivers Anthropic's investigation requests (Safety Cases), asks you not to edit the configuration after deployment. Setting `ReviewExpiryDays` is the exception. Lifecycle rules shouldn't be edited directly, because a bucket that lacks a required rule or adds an expiry rule fails **Test setup** or a later check. Anthropic also doesn't recommend changing the bucket's notification settings to get alerts.